**`ANTHROPIC_BEDROCK_REGION` and `--bedrock-region` in the `ant` CLI**

`ANTHROPIC_BEDROCK_REGION` is the environment variable that points `ant`, the official CLI for the Claude Platform, at Amazon Bedrock. Its value is a region name such as `us-east-1`. Once it is set, `ant` sends requests to Amazon Bedrock in that region and signs them with your AWS credentials. The `--bedrock-region` flag sets the region as well.

```sh
export ANTHROPIC_BEDROCK_REGION=us-east-1
ant beta:bedrock:agents list
```